A tabletop game narrator on the Claude API keeps long sessions small with a Python slice:

```python
messages[-N:]
```

Once a session outgrows the window, the reasoning on the remaining turns no longer verifies. Preserved thinking applies a prefix check: the conversation before a replayed `thinking` block must be unchanged. Dropping the oldest turns whole alters what precedes the retained blocks. The break is `rolling_truncation`, kind `blocks_removed`, and the `prefix_diff.py` diff script shows `messages[0..k] removed`.

Adjusting the window size will not help. Without the `compact-2026-09-04` beta, no client-side form keeps the thinking. With that beta, on-demand compaction does keep it, on one condition: the window must summarize older turns rather than only drop them. For the narrator, that means earlier scenes get condensed into a summary instead of simply disappearing from the request.